**Model calls picking up your terminal's values after a Compose upgrade**

A self-hosted Claude Managed Agents server can end up making model calls with a base URL, API key or auth token taken from the operator's terminal, because Docker Compose forwards those values. Prevent it by running `unset ANTHROPIC_BASE_URL ANTHROPIC_API_KEY ANTHROPIC_AUTH_TOKEN` before the upgrade's Compose commands. A separate terminal setting applies to stacks that run under a custom project name, which must be exported as `COMPOSE_PROJECT_NAME`.